**Q: I've already created an agent in Claude Managed Agents. What do I call to change it?**

Send a `POST` request to `/v1/agents/{agent_id}`. This is the Update Agent endpoint of the beta Managed Agents API. The one path parameter, `agent_id`, is a string holding the unique identifier of the agent you want to modify, for example `agent_011CZkYpogX7uDKUyvBTophP`. The changes themselves go in the JSON body.

On the Claude API, the full URL looks like this:

```
POST https://api.anthropic.com/v1/agents/agent_011CZkYpogX7uDKUyvBTophP
```

Include the header `anthropic-beta: managed-agents-2026-04-01`. A successful call returns a `BetaManagedAgentsAgent` object, which is the API's representation of a Managed Agents `agent`.